A product manager at a tenants' rights charity is drafting the agenda for her next meeting with the members who advise on the charity's chatbot. She wonders whether those members should be asked where the tool must stop answering. The National Domestic Workers Alliance (NDWA), which represents nannies, house cleaners, and home care workers, offers one example. Its AI support tool, Ask Aya, is built on Claude and governed by the workers it serves. Laura Liibbe, NDWA's senior director of product, told Anthropic that guardrails, the limits on what the tool will answer, are one of the biggest topics the product side discusses with its worker council. She framed the question this way: "what can we address with really solid information, and where does it need to be a human?" At NDWA, that line is worked out together with elected workers.